**Showing the summary word by word as it streams**

*I'd love a live typing effect while Claude condenses the chat, the way my UI renders normal replies. What events will a streamed compaction request give me?*

A typing effect isn't possible from the stream, because the summary is delivered in one piece. When you stream an on-demand compaction response (Claude Platform beta, header `compact-2026-09-04`), the `compaction` block that holds the summary and signature produces two events:

1. `content_block_start`, which carries the complete block
2. `content_block_stop`

No `content_block_delta` events are sent, so read the block directly from the start event. Your parser should also tolerate `ping` events, which may show up before these two or between them. A loading indicator suits this wait better than incremental text.